Commands that cause damage on a second run are a poor fit for long turns in self-hosted Claude Managed Agents on Docker Compose or Kubernetes. When the sandbox stops mid-call, the interrupted tool call is repeated from its beginning, while a call that your client approved comes back as an error instead. Having the agent push or upload work as it progresses is also advised. Both precautions respond to the 1-hour limit, which stops a sandbox after about an hour and continues the turn in a new one.